**We've got services in four languages that should all use `claude-opus-5-6`. Can I paste one model constant everywhere?**

Each Anthropic SDK spells the constant for `claude-opus-5-6` in its own way, so use the form that matches the language:

| SDK | Constant |
|---|---|
| Java | `Model.CLAUDE_OPUS_5_6` |
| PHP | `Model::CLAUDE_OPUS_5_6` |
| Ruby | `Anthropic::Model::CLAUDE_OPUS_5_6` |
| Rust | `Model::ClaudeOpus5_6` |

Java, PHP and Ruby share the uppercase name `CLAUDE_OPUS_5_6` and differ in how you reach it: a dot in Java, `::` in PHP, and the `Anthropic::Model` prefix in Ruby. Rust changes the name itself to the mixed-case `ClaudeOpus5_6`. In all four, the constant is what you pass as the model in a Messages API request.